**`McpSdkServerConfigStatus`**

`McpSdkServerConfigStatus` is the serializable form of `McpSdkServerConfig`, the Python Agent SDK's configuration for an in-process MCP server. It is the shape in which `get_mcp_status()` on `ClaudeSDKClient` reports such a server's config. Only two fields remain, `type` (`"sdk"`) and `name` (`str`), and the in-process `instance` object is omitted.

```python
# McpSdkServerConfig, as you define it (my_server is an MCP Server instance)
{"type": "sdk", "name": "inventory", "instance": my_server}

# McpSdkServerConfigStatus, as get_mcp_status() reports it
{"type": "sdk", "name": "inventory"}
```